Diego is adding a "high quality" switch to a cooking-class platform. He does not want to offer it to students who cannot use it, and his logs show a bare number, 2, that he cannot interpret.

The Zoom plugin's rule for the Zoom Video SDK for Web is always to check HD capability before enabling it. Two stream methods do that:

```javascript
const stream = client.getMediaStream();

const hdSupported = stream.isSupportHDVideo();
const maxQuality = stream.getVideoMaxQuality();
```

`isSupportHDVideo()` tells whether 720p is supported. `getVideoMaxQuality()` returns the maximum quality as a VideoQuality enum value: 0=90P, 1=180P, 2=360P, 3=720P and 4=1080P.

If the 2 in Diego's log came from `getVideoMaxQuality()`, the maximum was 360P, which is below 720p. A value of 3 would mean 720P, and 4 would mean 1080P.